How many permissions does a playback screen need? A developer at an escape-room company is building one so that puzzle designers can see what the hint agent said during a game, and she expects a separate grant for each view. On Claude Platform on AWS a single IAM action, `GetSession`, covers all of them. It authorizes `GET /v1/sessions/{id}` and these routes beneath it:

```text
/events
/events/stream
/resources
/resources/{id}
/threads
/threads/{id}
/threads/{id}/events
/threads/{id}/stream
```

That takes in the session's metadata, its event stream (the conversation history), its resources and its threads. The grant goes beyond summary details: anyone holding `GetSession` can read the conversation history, including each thread's events. Listing sessions is a different action, `ListSessions`.